The Errors tab in Claude Code's `/plugin` lists plugins whose entry sets a `headersHelper` command that Claude Code declined to run unattended. A `headersHelper` prints the HTTP headers for the plugin's archive download. A plugin lands in the tab during background auto-update, or at session start if its archive was never downloaded. The listing tells the user to install or update the plugin themselves.